**The setup skill of the Endor Labs Agent Kit**

The setup skill in the Endor Labs Agent Kit plugin for Claude Code walks through the full onboarding flow for endorctl, the Endor Labs CLI. The flow has these steps:

1. Check for an existing endorctl installation.
2. Download endorctl automatically if it is missing.
3. Collect the user's Endor Labs namespace.
4. Authenticate.
5. Run security scans.